**Q: Where does an end customer's `uprof_` ID go when Claude is called through Amazon Bedrock? Header, like on the Claude API?**

In the body. Bedrock reads the user profile ID from a top-level `user_profile_id` field, which replaces the `anthropic-user-profile-id` header. Add it selectively: only certain Bedrock models and endpoints accept the field, and the others can answer with a 400. The supported list is at `https://platform.claude.com/docs/en/manage-claude/user-profiles/platforms.md`.

Bedrock has no `/v1/user_profiles` endpoints, so create the profiles in a Claude API organization (one on Claude Platform on AWS also works) and link your AWS account to it before sending any ID. A successful Bedrock response doesn't confirm that the ID matches a real profile.